**Q: We use Claude Meetings, and I'm trying to work out where its usage ends up in our organization analytics. What does `claude_meetings` actually cover?**

In the `BetaAnalyticsUsageCostProductFilter` type of the Claude platform's beta organization Analytics API, `claude_meetings` is work that Claude Meetings runs for the organization rather than for a user account. It does not capture everything related to Claude Meetings, for two reasons.

First, some of that organization-level work is reported under `claude_code` instead, including work from before the organization's reports began to show `claude_meetings`. Second, other Claude Meetings usage, such as Claude using a member's connectors in a meeting, is reported as a member's own usage and not under `claude_meetings`.